An engineering manager has one developer who could spend time in the Model Context Protocol (MCP) community. Before committing, he wants to know what the people working on science-related questions plan to discuss first.

The initial agenda of the MCP Scientific Computing Interest Group has three topics, each with the status Open. The first is a quantities extension, covering units, dimensions and semantics in tool schemas. The second is reproducibility, meaning provenance and versioning metadata for computed results. The third is standards interoperability, which is about relating MCP to existing scientific formats and vocabularies. None of the three has a champion listed. The list is not exhaustive and will evolve as the group identifies new areas of interest, so his developer can also raise other themes in #scientific-computing-ig on the MCP Contributors Discord.